# Briefing for account managers: what we can tell customers about ZDR on Claude

Our product runs on Claude Platform, and customers (Anthropic calls them "end customers") may ask about zero data retention (ZDR). Please follow these rules.

**When the offer applies.** We offer ZDR to eligible end customers when their requests run on Claude models that require data retention. Setup has to be finished before we make the offer. The exception is a model for which Anthropic gave us a later date: setup for that model is due by that date, although we might have to accept the terms sooner.

**Who qualifies.** On the models our terms cover, only eligible business customers. Seeing a user profile for a customer tells you nothing about eligibility. For a customer that serves Claude to its own customers, ZDR can extend to its internal use only.

**What happens behind the scenes.** Setup has three steps: get the terms, have an admin accept them, then check eligibility, mark eligible end customers, and move their traffic to a workspace with ZDR. Requests to covered models end up in two groups. Eligible customers get ZDR, and the others get standard retention.

**When you may say "ZDR applies."** Wait until all four are true:

1. Access is on.
2. We've recorded that the customer is eligible.
3. We've marked the customer.
4. We've moved the customer's traffic.

**If the process differs.** Should Anthropic tell us that our end customers apply to Anthropic directly, we'd follow the separate "Let end customers apply for zero data retention" process rather than check eligibility ourselves. On Amazon Bedrock, that means sending each customer an enrollment link, and eligibility starts only with Anthropic's approval.